`sts:GetWebIdentityToken` and `sts:TagGetWebIdentityToken` are two AWS STS actions that every principal calling Claude Platform on AWS must be allowed to perform, whether it authenticates with SigV4 or an API key. Lacking either one produces a 403 `permission_error`, even when the `aws-external-anthropic` actions are granted. Among the five AWS managed policies for the platform, three are documented as including both actions: `AnthropicFullAccess`, `AnthropicLimitedAccess`, and `AnthropicReadOnlyAccess`. Administrator access includes them too. `AnthropicInferenceAccess` and `AnthropicSelfHostedEnvironmentAccess` are not named in that group, and a custom policy has to grant the two actions itself.